**Our clinic already has its own intake forms. If we use the client-intake skill in Anthropic's claude-for-legal legal-clinic plugin, where do its interview questions come from?**

They come from your forms if the supervising professor supplies them. The skill, run as `/legal-clinic:client-intake`, keeps a separate question set for each practice area at this path:

```
references/intake-templates/[area].md
```

Here `[area]` stands for the practice area. The plugin's cold-start setup populates these files from the professor's intake form, or from several forms if the professor has more than one. If the professor provides no form, the skill falls back to its own default question sets. A clinic with existing forms should therefore hand them over during cold-start so the templates are built from them.